To allow several Claude for Government tenants from one network, an administrator puts their IDs in a single header value with commas between them. Spaces around an ID make no difference, so the space after the comma here is harmless:

```text
Anthropic-Allowed-Tenant-Ids: umb_00000000-0000-4000-8000-000000000000, umb_11111111-1111-4111-8111-111111111111
```

A lone ID is also a valid value. This is the format of the tenant restrictions header, `Anthropic-Allowed-Tenant-Ids`, whose name may be written in any casing even though the UUIDs in its value have to be lowercase.